**Worked example: two members under Trusted Devices in Claude Code**

Consider an organization on the Team plan that has turned on Trusted Devices. Anthropic announced this beta feature on June 25, 2026 for Team and Enterprise plans, and it lets admins require a verified device for Remote Control, which members use to view or steer local Claude Code sessions remotely. Two members, Priya and Marco, each have a local Claude Code session that they want to reach through Remote Control.

**Priya** has neither `DISABLE_TELEMETRY` nor `DO_NOT_TRACK` set. She wants only to view her session, with no plan to steer it. The rule still applies to her, because under Trusted Devices members have to verify their device before viewing or steering a local session remotely. Her step is to verify her device.

**Marco** has `DO_NOT_TRACK` set and wants to steer his session remotely. Two conditions apply in his case. Like every member, he has to verify his device before remote access. He also needs to unset `DO_NOT_TRACK`, since a member with `DISABLE_TELEMETRY` or `DO_NOT_TRACK` set must unset it to use Remote Control once the organization requires trusted devices. Had Marco set `DISABLE_TELEMETRY` instead, he would need to unset that one in the same way.

| Member | Goal | Verify device | Unset |
|---|---|---|---|
| Priya | View a session | Yes | Nothing |
| Marco | Steer a session | Yes | `DO_NOT_TRACK` |